A pharmacy refill bot on Claude Fable 5.1 was recorded for an afternoon, and the recordings turn out to hold no model reasoning to send back. The developer wants to know where it went.

A test of preserved thinking, the Claude API check that validates replayed `thinking` blocks against the conversation that produced them, needs such blocks in the capture. Three causes leave a capture empty:

1. The request is the first of its conversation, which replays nothing by definition.
2. An adaptive-thinking model may answer a short turn with no thinking block at all. Claude Fable 5.1 at its default effort often does, so a set of short exchanges can carry no thinking anywhere.
3. The application strips thinking before sending, leaving nothing to check.

In each case zero dropped blocks proves nothing. `drop_block_probe.py --dry-run`, pointed at the capture folder, prints the number of blocks it will replay.